A wait call, meaning Claude's call to the tool named `wait` in async tools for the Claude Messages API, needs its own `tool_result` just as other calls do. The message right after Claude's response has to answer every call of that response, ahead of any other content. If a call has no result there, or other content comes before its result, the API returns the 400 error `` `tool_use` ids were found without `tool_result` blocks immediately after ``.